**Logins and Developer API keys: the workspace that Terraform uses**

A login, used with the Anthropic Terraform provider, acts in the workspace that you picked when you signed in. If you picked none, it acts in the organization's default workspace. This holds unless the login's only OAuth scope is `org:admin`, in which case the login isn't tied to any workspace. A workspace-scoped Developer API key follows a shorter rule: it acts in the workspace that it's scoped to.